**Q: I've just built an MCP server that serves skills. How do I hook it up to Claude Code to start testing?**

Run two commands in your terminal, replacing the example URL with your server's own:

```bash
claude mcp add --transport http docs https://mcp.example.com/mcp
claude --debug=mcp
```

The first adds the server under the name `docs`. The second starts Claude Code with MCP debugging, and the debug log names any skill entries that were dropped. Skills from a server added this way require Claude Code v2.1.331 or later.

Keep in mind that Claude Code skips the 32 KiB frontmatter limit and the limits on scanned skills for a directly added server, so check both sets of limits yourself.